Which changes call for a Privacy Impact Assessment (PIA), what outline to follow, how deep to go, and whose sign-off is needed all vary from one privacy team to another. In Anthropic's claude-for-legal privacy-legal plugin, those four answers live under the heading `## PIA house style` in the configuration file `~/.claude/plugins/config/claude-for-legal/privacy-legal/CLAUDE.md`. The outline stored there is a template extracted from the team's seed PIA, an assessment it is happy with. Reading that heading is an instruction given to Claude by the pia-generation skill.